**Decision guide: what to ask Claude for after the toolkit exists**

Claude can produce a program design toolkit as an Excel workbook whose sheets each stand alone as tools while linking into one framework. Planners use this for efforts such as apprenticeship pipelines, workforce reentry programs and skills training for career changers, and for showing impact to funders. Once the workbook is built, the same conversation can continue in three directions, depending on the need.

**You need to get the program off the ground.** Ask Claude to add a sheet with a first-year implementation timeline in Gantt-style formatting. Have it split the year into planning/partnership development, staff hiring and training, participant recruitment, program launch and ongoing operations. Request key milestones, dependencies and decision points as well.

**You need to recruit participants or engage stakeholders.** Ask for external-facing materials drawn from the toolkit. A one-page overview can tell potential participants what the program offers, who is eligible, what the benefits are and how to apply. An FAQ document can answer common questions from participants, employers and funders.

**You need to measure progress toward outcomes.** Ask for a participant tracking sheet connected to the toolkit's evaluation framework, the sheet that defines indicators and how data is collected. The tracking sheet can carry fields for intake data, training progress, certification completion, job placement details and retention milestones. Dropdown menus record status, and automatic calculations show progress toward the outcome targets.